**Requiring approval for every MCP skill load**

You may want Claude to check with you every time it loads a skill from an MCP server in Claude Code (v2.1.331 and up), whatever the permission mode, including auto, plan, and `bypassPermissions`. That control covers loads that Claude starts. It isn't guaranteed for a skill command you type yourself or send through Remote Control, as the skill can load unapproved in those two cases. Either of two settings creates the requirement: an ask rule, such as `Skill(mcp__docs__*)` added to `ask` for a server named `docs`, or the **Restrict to Always ask** option.